**`BetaNodeFilePolicy` and `BetaLocalFilePolicy` inspect the SDK's own filesystem**

`BetaNodeFilePolicy` is the TypeScript name, and `BetaLocalFilePolicy` the Python name, of the path check that ships with Claude's beta browser toolset. It examines paths on the filesystem of whichever process runs the SDK. A remote browser, such as one in another container or at a hosted service, reads and writes a filesystem of its own, so this check doesn't protect it. The SDK has no way to detect that the browser is remote.